Claude for higher education is a collection on Claude Academy that brings together courses, guides, and workflows. Its stated purpose is to build AI fluency across a campus. The material addresses faculty, students, researchers, and the teams that bring Claude to their institution. Three courses are marked "Start here": AI Fluency for educators, AI Fluency for students, and Claude 101.